**The message threads guide and the Resumable Messages rules tell me different things for the same stop. Which one wins? And is this thing even GA?**

The resumption rules win whenever the request enables Resumable Messages. They cover SDK helpers, client and server tools, message threads, Message Batches and other features, and they replace those features' own steps for the same stop.

It isn't GA. Resumable Messages is a beta feature of Claude Platform, with the beta header `resumption-2026-10-08`. It's provided under your agreement with Anthropic, such as the Commercial Terms of Service, together with the Beta Services section of the Service Specific Terms.